A finance partner asks the head of developer productivity what each team spends on its AI coding assistant and how much it gets used, and she has no figures to give. Anthropic's "The path to an AI-native SDLC" (December 17, 2026) treats this visibility as a prerequisite: Claude Code sessions should export telemetry to a system the organization already monitors.

With that export in place, she can see three things for each team: usage, cost and tool failures. The authors name three uses for the data. It helps identify bottlenecks, it helps build the business case, and it helps catch technical issues quickly. The article asks for this to be true for at least one team before Step 1, in which the organization agrees on its overall targets, so she can begin with a single team's sessions.